Owen, a site reliability engineer, wrote a script to show session details at the bottom of Claude Code and pointed his settings at it. The spot where the text belongs stays empty.

When a configured Claude Code status line doesn't appear, three basic checks come first. Owen verifies that the script is executable:

```bash
chmod +x ~/.claude/statusline.sh
```

Next he confirms that the script writes its output to stdout, not stderr. Then he runs the script manually to see that it produces output at all.

Two other causes also leave the status line blank. One is a folder he hasn't trusted: the line stays empty until he accepts the workspace trust dialog for the folder, or for a parent directory whose trust extends to it. The other is a failing script, because Claude Code displays the output only after the script exits with code 0.